A beekeeping-journal app lengthens how long a chat stays stored once the keeper heads out to the hives. One turn's cost jumps, and the developer fears that every later turn will cost as much.

The jump comes from raising the prompt cache duration on the Claude API from 5 minutes to 1 hour mid-conversation. The first 1-hour request that adds a turn rewrites the prompt at the 1-hour price, and that happens once. In Anthropic's October 21, 2026 tests on Claude Fable 5.1, Claude Opus 5.5, Claude Sonnet 5.5 and Claude Haiku 5.5, the next 1-hour request read the entire prompt in 36 of 36 trials. A system prompt cached at 1 hour from the first request was still read (12 of 12). The app can cache its system prompt at 1 hour from the outset and budget for one rewrite of the rest.